**`organization_id` at a glance**

`organization_id` is one field name with two formats in the Claude Compliance API.

| Where | Format | Note |
| --- | --- | --- |
| Activity Feed records | `org_`-prefixed | |
| Chat and project records | `org_`-prefixed | Deprecated; use `organization_uuid` |
| Effective organization settings response | Bare UUID | Never the `org_` form |

Outside the Compliance API, most Anthropic APIs use the `org_`-prefixed form.